**A skill shared on its own on Claude Enterprise**

A skill shared on its own can arrive already turned on for a person you name on a Claude Enterprise plan, even where your list shows that skill as a plugin. Two conditions must hold: security scanning is on for your organization, and the skill's scan passes with no warning. The recipient's notice then says that the skill is on, and the recipient can turn it off. On a Team plan, anything shared stays off until the recipient enables it.